When a workload's signed JWT verifies against its issuer's public keys (the JWKS) and also satisfies the match conditions of the federation rule, Anthropic hands back a Claude API credential. The JWT arrives through `POST /v1/oauth/token` under the `jwt-bearer` grant defined in RFC 7523. What comes back has a short lifetime and represents the rule's target service account, a named non-human identity in your organization. You can recognize this Workload Identity Federation access token by its form, `sk-ant-oat01-...`.